A finance analyst looks up the reasoning behind a change in the budgeting calendar. The same information sits in a short chat message, an official document and a later update. She wonders which of them Claude will lean on when it writes her answer.

For this case the knowledge-synthesis skill, part of Anthropic's enterprise-search plugin, sets a deduplication priority, an order of preference for when the same information exists in multiple sources:

```
1. The most complete version (fullest context)
2. The most authoritative source (official doc > chat)
3. The most recent version (latest update wins for evolving info)
```

Completeness comes first, so the version with the fullest context is preferred. Authority comes second, which puts the official document above the chat message. Recency comes third, and for information that is still evolving the latest update wins.